`ant beta:sessions create` is how the claude-quickstarts Cloudflare Containers demo is tested. From the `cloudflare-containers` directory, `jq` reads the agent and environment IDs out of `claude-lock.json`, where each resource is keyed by the file that declares it. The session starts with a `user.message`, and `npx wrangler tail` shows the logs.

```sh
lock=../webhook-demo/claude-lock.json
agent=$(jq -r '.resources["./agents/webhook-demo.md"].id' "$lock")
environment=$(jq -r '.resources["./environments/webhook-demo.yaml"].id' "$lock")
ant beta:sessions create --agent "$agent" --environment-id "$environment" \
  --initial-event '{type: user.message, content: [{type: text, text: "Which tools do you have? Try each one."}]}'
npx wrangler tail
```